**The limit of chatting with an AI**

Time savings from a chat stop when you step away, because each step depends on your direction. Getting past that limit requires turning over an entire workflow and having a way to tell whether the output is trustworthy. The Claude Academy course AI Fluency for Scientists (beta) calls this working agentically. Its lessons under "Learn to work agentically" produce two results: a skill that has been tested and handles a portion of your work as you would, and a weekly agent covering your field.